# Worked Example: A /review-pr Command for Claude Code

This example reads a slash command, a Markdown prompt file that Claude Code runs by name, against the advice in the command-development skill of Anthropic's plugin-dev plugin.

```markdown
---
description: Review PR with priority and assignee
argument-hint: [pr-number] [priority] [assignee]
---

Review pull request #$1 with priority level $2.
After review, assign to $3 for follow-up.
```

The YAML block at the top is the frontmatter. Its `argument-hint` field is a string with no default that documents the expected arguments for autocomplete. According to the skill, the hint helps users understand the arguments, improves command discovery and documents the command's interface.

In the body, `$1`, `$2` and `$3` are positional placeholders that capture individual arguments. The call `/review-pr 123 high alice` expands to:

```
Review pull request #123 with priority level high.
After review, assign to alice for follow-up.
```

A user might also supply no number. The skill's argument advice is to check for required arguments in the prompt, suggest defaults when they are missing, explain the expected format, and consider missing or invalid input. Its one-argument example shows a usage message in that case:

```markdown
---
argument-hint: [pr-number]
---

$IF($1,
Review PR #$1,
Please provide a PR number. Usage: /review-pr [number]
)
```

The skill's five design practices serve as a last check. The name review-pr is one of its own examples of verb-noun naming, and the hint satisfies the rule to always provide `argument-hint`. The other three ask for one task per command, a description that is self-explanatory in `/help`, and `allowed-tools` when dependencies need to be explicit.